A natural tone and an understanding of context are the two qualities Anthropic credits for making Claude effective in customer support with no need for extensive customization. The claim appears, without a model version attached, in Anthropic's case study on Chatbase, which adds that the platform's customers consistently stayed with Claude once they had implemented it.